A secondhand bookshop generates short blurbs for its printed shelf cards using Claude Opus 5, with reasoning turned off through `{"type": "disabled"}`. A few cards were printed with a literal `<thinking>` tag and other angle-bracket markup in the middle of the copy. The shop's developer keeps extending a regular expression that scrubs each new tag as it is discovered.

Those tags are internal markup, and Claude Opus 5 can include them in its visible text when thinking is off. The recommended remedy changes the request: enable adaptive thinking and pick a lower effort level.

```json
{
  "thinking": {"type": "adaptive"},
  "output_config": {"effort": "low"}
}
```

Leaving `thinking` out of the request also selects adaptive thinking. If thinking has to remain off, the prompt should carry no instruction telling the model not to think, since such wording makes the tags more likely.